A date-shaped string, `2026-10-21`, goes along with the requests that this version of the beta Anthropic Rust SDK makes. It identifies the API version, which each request to the Claude API has. The string is distinct from the version number of the `anthropic` crate, which follows semantic versioning (SemVer) as Cargo defines it.